**I'm new to Claude plugins. I assumed that once I add Meltwater from the Claude marketplace, I can use it without being a Meltwater customer. Is that right?**

No, that assumption is mistaken. The Claude marketplace listing for Meltwater says plainly: "Requires an active Meltwater subscription." What the plugin offers is the Meltwater MCP server, whose job is to connect AI tools and workflows to Meltwater's media and social intelligence, including billions of searchable news articles and social posts. Using that connection depends on holding a Meltwater subscription, and the subscription has to be active.